A database restore sets a waiting period for idle cleanup in self-hosted Claude Managed Agents. Idle cleanup deletes `/workspace` files once a session has been idle for a set time, and after any restore it can delete files that you still need. When your rollback ended in a restore, leave cleanup off until your usual idle limit has elapsed, measured from the restore itself. For a 7-day limit, that is 7 days after the restore. A deployment on 0.17.x or earlier also has to wait for its next upgrade.